# Host hardening for Claude Code runners: VM or Kubernetes?

A session on a self-hosted Claude Code runner runs as the runner's user. Behind the self-hosted Agent Proxy (public beta), you limit what that user can reach on the host, and the method depends on where the runner runs.

**Tracing the runner.** Both platforms need `kernel.yama.ptrace_scope` at 1 or higher, which stops a session from tracing the runner. Put the setting in the image or startup configuration of the VM, or of the Kubernetes node. A missing `/proc/sys/kernel/yama/ptrace_scope` means that you need a kernel that enables Yama.

**Host sockets.**
- On a VM, keep these lines from the example runner unit, which hide the host's sockets under `/run` and `/tmp`, and leave the user out of groups such as `docker`:

  ```text
  TemporaryFileSystem=/run:ro
  PrivateTmp=yes
  ```

- In Kubernetes or Docker, mount no host socket or folder (`hostPath` is one way such a mount happens), and avoid the host's network.

**The cloud metadata server.** Block the sessions' account or pod from it, not the entire machine.
- On a VM, the runner egress rule, the outbound rule applied to runners, already does this. It refuses metadata addresses for the runner's user over IPv4 and IPv6, while other accounts keep their access.
- In Kubernetes, use your cloud's control.

Expect a side effect: credentials that the metadata server hands out stop reaching sessions.

**The starting secret on on-demand VMs.** Use your platform's secret delivery for the secret that a runner starts with. User data and instance metadata are the wrong places for it, and you should check that the VM's user data contains no secret.